Amira, the AI reading tutor from Amira Learning, "never does public LLM inference during student sessions," according to Chief AI Scientist Ran Liu in Anthropic's case study. LLM stands for large language model. Liu also stated that the company is fully FERPA-compliant and committed to protecting student data, and that it does not send identifiable information to any external machine learning services.